**Claude Desktop deployment packages: `.pkg` and MSIX**

The `.pkg` installer and the MSIX package are the formats for distributing Claude Desktop through enterprise deployment tools. On macOS, IT deploys the `.pkg` installer through a mobile device management (MDM) tool, as described in [Deploy Claude Desktop for macOS](https://support.claude.com/en/articles/12611117-deploy-claude-desktop-for-macos). On Windows, IT deploys the MSIX package, and [Deploy Claude Desktop for Windows](https://support.claude.com/en/articles/12622703-deploy-claude-desktop-for-windows) covers the enterprise options, silent installation among them.